**One bucket, separate prefixes for each Anthropic org?**

*That's how we normally split tenants in S3, so I figured it would work for EFS too.*

It won't. With Enterprise Frontier Safeguards (EFS), which is in beta, a customer-owned bucket becomes tied to one Anthropic organization when it's used, so a second organization can't share it. Give each organization a separate bucket and a separate KMS key. What organizations can share is the AWS account: both buckets may live in the same one, provided each bucket is set up with its own CloudFormation stack or its own Terraform folder.